The issues of the modelcontextprotocol/ext-skills GitHub repository track proposals, implementation work and coordination for the Model Context Protocol (MCP) Skills extension. They link to SDK or client issues in the places where an implementation lives. Owners, progress and priorities are maintained in these issues, and the Skills Over MCP Working Group's charter does not hold that information.